**Q: An illiquid sleeve shows up outside its band. Does the drift report treat that as something to trade?**

No trade instruction follows from it. The drift-analysis template used by the portfolio-rebalance-review skill in Anthropic's Claude for Financial Advisors plugin calls any illiquid sleeve outside its band "a pacing signal, not a trade instruction", and gives the reason: "it cannot be traded back." The note sits directly under the drift table, which compares each asset class's target percentage with its current percentage and shows the drift and the dollars over or under.